The permission policy that the agent toolset falls back on in Claude Managed Agents can be chosen while the agent is being defined. In Go (beta types), the choice is nested three levels down: the toolset holds a default config, the default config holds a policy union, and the union holds the chosen policy. For the auto policy:

```go
defaults := anthropic.BetaManagedAgentsAgentToolsetDefaultConfigParams{
    PermissionPolicy: anthropic.BetaManagedAgentsAgentToolsetDefaultConfigParamsPermissionPolicyUnion{
        OfAuto: &anthropic.BetaManagedAgentsAutoPolicyParam{},
    },
}
```

Assign this value to `DefaultConfig` on `anthropic.BetaManagedAgentsAgentToolset20260401Params`, as in `DefaultConfig: defaults`.